**Q: I came across something called the "Financial Tear Sheet Generator" in Anthropic's financial-services repo. What does it actually do?**

It is the `tear-sheet` skill in the partner-built S&P Global plugin, kept in Anthropic's anthropics/financial-services GitHub repository. A tear sheet is a short company overview document, and this skill generates one tailored to a particular audience. It pulls live data from S&P Capital IQ through the Kensho LLM-ready API MCP server and formats the result as a professional Word document. The plugin's README lists an S&P Global LLM-ready API subscription as a requirement. It also states that generated outputs and data are not guaranteed to be correct and should always be verified.